# Reference: tracing Mobile app restriction changes on Claude Enterprise

Mobile app restriction is the Claude organization setting that allows or blocks work accounts in Claude Mobile apps and mobile browsers. On Enterprise plans it can be set for the organization or on a custom role, and both kinds of change are recorded in the audit logs and the Compliance API.

| Change | Audit log events | Compliance API events |
|---|---|---|
| Organization setting | `org_public_mobile_apps_enabled`, `org_public_mobile_apps_disabled`, `org_managed_mobile_apps_enabled`, `org_managed_mobile_apps_disabled` | `claude_organization_settings_updated` |
| Role restriction | `org_role_permission_added`, `org_role_permission_removed` | `rbac_role_permission_added`, `rbac_role_permission_removed` |

For role events, the action field identifies the restriction in both places. Block unmanaged apps appears as `taint_public_mobile_apps_blocked`. Block all mobile apps appears as that value together with `taint_managed_mobile_apps_blocked`.

Removal events deserve attention because anyone able to manage roles can lift a role's restriction, including one covering that same person. The logs don't show who tried to open a blocked app, since individual blocked attempts aren't logged.

Interpreting a change also requires knowing where the organization started:

- **Most organizations** default to No restriction.
- **HIPAA first enabled starting December 2, 2026:** the starting value is Block all mobile apps, which also covers mobile browsers that can be detected.
- **HIPAA enabled before December 2, 2026:** the starting value is No restriction, and applying the HIPAA configuration later doesn't alter it.

In a HIPAA-ready organization, Owners, Primary Owners, and users in custom roles with Owner access can change the setting. The features covered by the organization's BAA stay the same whichever option is selected.